**How to confirm that a Claude request can use the memory tool**

Four checks establish whether a planned integration falls inside the memory tool's support and which data handling terms describe it. The memory tool lets Claude create, read, update and delete files that persist between sessions, while your application runs each operation.

1. **Check the API.** Send the request through the Messages API. That is where the memory tool carries the status "Available".

2. **Check the model.** The Messages API status extends to all models, so the choice can rest on the task. An agent on `claude-opus-5-5` and one on `claude-haiku-4-5-20251001` can both use memory.

3. **Check the platform.** Find your route among these seven, each of which provides the tool through the Messages API for all models:
   - Claude API
   - Amazon Bedrock
   - Amazon Bedrock (bedrock-runtime)
   - Claude Platform on AWS
   - Claude Models on Google Cloud (Anthropic managed)
   - Claude Models on Google Cloud (Google managed)
   - Microsoft Foundry

4. **Check the data handling terms and their scope.** The terms apply to the `/v1/messages` endpoint used with the `memory` tool. For such requests, the tool is eligible for zero data retention (ZDR) with restrictions for Covered Models, and it is HIPAA eligible.

Steps 2 and 4 treat models differently, and the two are easy to confuse. Availability has no model exception. ZDR eligibility does: restrictions apply to the models classed as Covered Models. A model can therefore pass step 2 and still be subject to ZDR restrictions in step 4, so record the two answers separately rather than writing "all models" for both.